# Self-test: roles, blocks and who runs what in Claude API tool use

Decide whether each statement is true or false before reading the answer.

**1. "Tool output is sent to Claude under a role named `tool`."**
False. Special roles such as `tool` or `function` come from other APIs. The Claude API folds tool use into the two roles that a conversation already has, `user` and `assistant`.

**2. "A `tool_result` block belongs in an `assistant` message, since it answers the assistant's call."**
False. Messages are built from arrays of `text`, `image`, `tool_use` and `tool_result` blocks. An `assistant` message holds what the AI generated plus its `tool_use` calls. A `user` message holds client content plus `tool_result` blocks, as in this example:

```json
{
  "role": "user",
  "content": [
    {
      "type": "tool_result",
      "tool_use_id": "toolu_01A09q90qw90lq917835lq9",
      "content": "15 degrees"
    }
  ]
}
```

**3. "Every tool Claude uses needs my code to execute it."**
False. Only client tools are run by the developer's code and answered with `tool_result` blocks. A server tool, such as web search, is run internally by Claude, and its results are built into the response with no extra user interaction.

**4. "A `server_tool_use` block can show up without a result block."**
True. A single response may contain a client `tool_use` block together with a `server_tool_use` block that has no result. The server call has simply not completed.

**5. "If that result block is missing, it never comes."**
False. The result block for the unfinished server call arrives in a later response.